The operations manager of an engineering consultancy tells staff to keep Claude working inside the current job folder and to use a short list of supplier sites. People forget, so he asks whether Claude Desktop on 3P (third-party) has settings for both.

Network and file access is managed with four keys in the Capabilities category. For files there are `allowedWorkspaceFolders` (Allowed workspace folders) and `blockReadsOutsideWorkingDirectories` (Block reads outside working directories). For the network there are `allowedEgressHosts` (Allowed egress hosts, where egress means outbound traffic) and `skipWebFetchPreflight` (Skip WebFetch domain check). Before version 19.28495.0, `allowedEgressHosts` was called `coworkEgressAllowedHosts`. His IT provider can set these keys in an MDM profile or the local configuration file, or return them from a bootstrap server, unless a key is labeled otherwise. All four also work with Admin Console deployments.